**Q: I assumed MCP got a dedicated capability just for third-party OAuth. What is it called?**

SEP-1036 didn't create one. The authors of this Model Context Protocol proposal (created 2025-07-22, status Final) did consider a capability specific to external, third-party authorization with OAuth, but they rejected it. They chose the more general URL mode elicitation, a `url` mode added to the existing elicitation client capability, in which the server directs the user to a URL in the browser. The deciding advantage was that it supports multiple use cases: external OAuth flows, but also collecting sensitive credentials and handling payments. The proposal records the design as accepted, and later protocol changes appear only in the current MCP specification.